**Old instructions that nobody calls anymore**

Priya, a backend developer, has collected a dozen reusable instruction sets in Claude Code over a year: one for a retired deploy process, one for a database she no longer touches. She assumes they cost nothing while they sit idle.

That assumption is only partly right. A skill in Claude Code is a `SKILL.md` file of instructions, and its body loads only when the skill is used. But Claude also sees a listing of the available skills, and every skill in that listing adds to the context on every turn, whether or not anyone invokes it.

To see the cost, Priya runs `/skill-doctor` in her terminal. It reports each skill's cost and usage so she can choose which to turn off. It needs Claude Code v2.1.252 or later, isn't available in sessions that skip feature-flag fetching, and leaves bundled and enterprise skills out of its report.